# Worked example: sharing an environment on Claude Platform on AWS

An engineer has finished preparing an environment on Claude Platform on AWS. Until now only her own account could see it, and it carries a metadata key named `draft`. She wants every account to see it and wants that key gone. One call to the beta Update Environment method does both.

Visibility is set by `scope`. The value `"account"` restricts an environment to the account that owns it, and `"organization"` makes it visible to all accounts, so she sends `"organization"`. The `metadata` parameter carries user-provided key-value pairs, and a key is deleted by giving it a value of null or an empty string. She uses null.

```bash
curl https://aws-external-anthropic.$AWS_REGION.api.aws/v1/environments/$ENVIRONMENT_ID \
    -H 'Content-Type: application/json' \
    -H 'anthropic-version: 2026-10-21' \
    -H 'anthropic-beta: managed-agents-2026-04-01' \
    --aws-sigv4 "aws:amz:$AWS_REGION:aws-external-anthropic" \
    --user "$AWS_ACCESS_KEY_ID:$AWS_SECRET_ACCESS_KEY" \
    -H "x-amz-security-token: $AWS_SESSION_TOKEN" \
    -H "anthropic-workspace-id: $ANTHROPIC_AWS_WORKSPACE_ID" \
    -d '{
          "scope": "organization",
          "metadata": {"draft": null}
        }'
```

The `--aws-sigv4` and `--user` options sign the request with her AWS access key and secret. The session token travels in `x-amz-security-token`, and `anthropic-workspace-id` names the workspace. The region appears twice, once in the hostname and once in the signing string.

Should the call return HTTP 403 with the error code `environment_update_disabled`, Anthropic has switched off environment updates for her organization. She could not make this change in that case, but existing environments would still work as they are.